**One message for new answers and finished background work**

No separate message is used for a background result that is ready at the moment an async tool loop answers Claude's tool calls. It travels in the same `user` message to the Claude Messages API. If Claude calls `list_packages` just after the `run_tests` job has finished, that message carries the package list and then the test summary. Anthropic's Python example sets this order by unpacking the answers to the current calls ahead of the finished outcomes, which are named late results:

```python
add_results([*first_results, *late_results])
```